**Why are my Claude API cache write tokens priced above normal input tokens? I thought caching was a discount.**

The discount is on reads, and storing content carries a premium. With prompt caching, a write that keeps the cache valid for 5 minutes costs 1.25x the model's base input price, and a write that keeps it valid for 1 hour costs 2x. A cache read (hit) costs between 0.025x and 0.1x base input, depending on the model, and has the same duration as the write that preceded it.

Claude Sonnet 4.6 shows the pattern. Base input is $3 per million tokens, a 5-minute write is $3.75, a 1-hour write is $6, and a read is $0.30. That read is 0.1x, which is the top of the range.